**Honestly, if I'm delegating a job to Claude Cowork, why would I want it quizzing me first? Doesn't that just slow things down?**

Austin Lau of Anthropic argued in June 2026 that skipping the questions costs more. Having Claude ask clarifying questions before a Claude Cowork task surfaces things you didn't think to specify: which time period to look at, what "good" means here, or which edge cases you know about and Claude doesn't. The trap, he says, is assuming Claude already knows what is obvious to you. By his estimate, answering five questions up front costs 30 seconds. Discovering those same gaps after the work is done costs time and tokens, and he describes it as a pain to fix.